Reasoning that Claude produced in recent turns can survive a summary of older messages, provided the API wrote the summary and conditions such as unchanged kept turns are met. Getting this behavior takes a supported model, a call to the Messages API, and an explicit opt-in, because the capability is still a beta that only some models offer. Claude Platform calls it compaction and preserved thinking, and the opt-in is the beta header below, shown as a Python list to pass as the `betas` argument of `client.beta.messages.create`:

```python
BETAS = ["compact-2026-09-04"]
```